`task-budgets-2026-03-13` is the beta header that Claude API requests had to include to use task budgets, which launched in beta on Claude Opus 4.7 on April 16, 2026. A task budget is an advisory token allowance for a full agentic loop. Two other Opus 4.7 features from the same day worked without any beta header: the `xhigh` effort level and high-resolution image input.